**I'm eager to start handing my work to Claude. Should I sort anything out beforehand?**

Claude Academy's "AI Fluency for Scientists (beta)" course advises settling two things before you give an AI your work. Develop a plan for how you will collaborate with it, and decide what data you feel comfortable sharing with it. The course makes this its opening section, "Lay the groundwork." By the end of that section you should understand different approaches for collaborating with AI and have rules for what you want to share. The course, which is meant for working life scientists, also teaches how to get help analyzing sensitive data without sharing the data.